**Decision guide: which content should Claude Code's OpenTelemetry output carry?**

Claude Code can emit OpenTelemetry logs and traces, and separate environment variables decide which session content appears in them. Pick by the question the telemetry has to answer.

*What did the model reply?* `OTEL_LOG_ASSISTANT_RESPONSES=1` puts response text on `assistant_response` log events. Left unset, it follows `OTEL_LOG_USER_PROMPTS`. To log prompts while keeping responses redacted, set it to `0`.

*How was a tool called, and why did it fail?* `OTEL_LOG_TOOL_DETAILS=1` adds tool input arguments, MCP server names, user-authored workflow names, and raw tool error strings to traces and logs. The value `0` hides third-party plugin and skill names that can show up when the variable is unset. MCP server and tool names still appear in some span attributes, `tool_name` among them, whatever the setting.

*What content passed through a tool?* `OTEL_LOG_TOOL_CONTENT=1` includes tool content in the `tool.output` span event. Tracing is required, and the option is disabled by default to protect sensitive data. Span attributes that carry tool content have gates of their own.

*What exactly went to and from the API?* `OTEL_LOG_RAW_API_BODIES` emits Anthropic Messages API JSON as `api_request_body` and `api_response_body` log events. Choose `1` for inline bodies truncated at the content limit, or `file:<dir>` for untruncated bodies on disk with a `body_ref` path in the event. It is off by default, and a body can hold the entire conversation history.

None of the four can be turned on from project or local settings, so use the shell, user settings, or managed settings. The two tool variables have one exception: their off values are honored in project and local settings.